During an evening shift, an on-call engineer at an electronics shop that runs its agents through AWS is asked to give one customer's session a name that the morning team will recognize. She has a terminal, her AWS credentials and the session ID.

Managed Agents Update Session (beta) sets the session's `title`. On Claude Platform on AWS, the whole call is:

```bash
curl https://aws-external-anthropic.$AWS_REGION.api.aws/v1/sessions/$SESSION_ID \
    -H 'Content-Type: application/json' \
    -H 'anthropic-version: 2026-10-21' \
    -H 'anthropic-beta: managed-agents-2026-04-01' \
    --aws-sigv4 "aws:amz:$AWS_REGION:aws-external-anthropic" \
    --user "$AWS_ACCESS_KEY_ID:$AWS_SECRET_ACCESS_KEY" \
    -H "x-amz-security-token: $AWS_SESSION_TOKEN" \
    -H "anthropic-workspace-id: $ANTHROPIC_AWS_WORKSPACE_ID" \
    -d '{"title": "Order #1234 inquiry"}'
```

Six shell variables need values first: the region, the session ID, the access key ID, the secret access key, the AWS session token and the workspace ID. The `--aws-sigv4` and `--user` options sign the request with AWS SigV4, so no Anthropic API key appears. The operation returns the Managed Agents session object.